A developer building a hiking planner wants Claude to check conditions at a trailhead. She described a `get_weather` function in her Claude API request and expected a forecast back. The response only names the function and gives a location as input.

That response is the first step of a user-defined tool call. A user-defined tool is a function that the developer describes to Claude and runs in her own code. When Claude uses one, the response contains a `tool_use` block holding the input, and her application has three jobs:

1. Execute `get_weather` with the input that the `tool_use` block provides.
2. Send the result back in a `tool_result` message.
3. Continue the conversation with another API request.

The forecast was missing because the planner stopped before step 1. Claude asks for the call, and the planner's code performs it.